The YAML frontmatter of `SKILL.md`, the file that tops a custom Agent Skill for Claude Platform, has two constrained fields. `name` is capped at 64 characters and consists of lowercase letters, numbers and hyphens only. It cannot include XML tags or the reserved words `anthropic` and `claude`. `description` cannot be empty, is capped at 1,024 characters, and cannot include XML tags either.